`/legal-clinic:research-start`, `/legal-clinic:memo` and `/legal-clinic:draft` are the research and drafting commands in the legal-clinic plugin of Anthropic's Claude for Legal. The research-start command gives a research roadmap of statutes, case law and search terms. The memo command writes an analysis memo scaffolded on IRAC (issue, rule, application, conclusion) and flags research gaps. The draft command produces a first draft of a common clinic document. None of these outputs is legal advice; each is a draft for attorney review.